**Which Claude Managed Agents webhook events leave me with nothing to look up afterwards?**

The seven deletion events: `session.deleted`, `vault.deleted`, `vault_credential.deleted`, `agent.deleted`, `deployment.deleted`, `environment.deleted` and `memory_store.deleted`. Managed Agents payloads hold only an event type and resource IDs, so the usual pattern is to fetch the resource on receipt. After a deletion no object is left to fetch, and the handler must treat the event itself as final.

With the Python SDK, branch before the fetch. Here `event` is the value returned by `client.beta.webhooks.unwrap()`:

```python
data = event.data
match data.type:
    case "session.deleted":
        remove_local_record(data.session_id)  # your code; no fetch
    case "session.updated":
        session = client.beta.sessions.retrieve(data.session_id)
        save_local_record(session)  # your code
```

A `.deleted` event can arrive before the `.archived` event for the same resource.